Nightly, a set of containers at a seed distributor turns harvest logs into summaries. They live in a VPC (an AWS virtual private cloud), and the network team connects that VPC to services through AWS PrivateLink. The developer wants Agent Skills and code execution from Claude Platform on AWS but guesses that a service operated by Anthropic can't be reached this way, and starts sketching a relay server.

Claude Platform on AWS supports AWS PrivateLink for connecting a VPC to its endpoint, so the team's usual method is available. The endpoint's base URL has this form:

```
aws-external-anthropic.{region}.api.aws
```

PrivateLink concerns the connection from the VPC to that endpoint. Anthropic remains the operator of the stack and the data processor for inference inputs and outputs.